Woodstitch — Human TTS & Voice AI Evals is a plugin listed in the Claude marketplace on claude.com. TTS stands for text-to-speech, and the plugin's purpose is to have a user's text-to-speech audio evaluated by people. Its listing says that paid human listeners judge the audio and that they judge it blind. The plugin adds the Woodstitch MCP tools along with a skill for running listening tests.